The extension file `data/tls.ext` is three lines long in the quickstart for MCP tunnels, Claude Platform's research preview for calling private MCP servers. OpenSSL reads it through `-extfile data/tls.ext` when signing the proxy's server certificate. The first line lists the tunnel domain and its wildcard, taken from the `TUNNEL_DOMAIN` shell variable. On macOS/Linux it is written as follows:

```bash
cat > data/tls.ext <<EOF
subjectAltName = DNS:${TUNNEL_DOMAIN},DNS:*.${TUNNEL_DOMAIN}
authorityKeyIdentifier = keyid,issuer
extendedKeyUsage = serverAuth
EOF
```